**Q: How does the Claude API know my retry belongs to an earlier refusal? Do I open a billing ticket or something?**

No ticket is involved, because the link is a token that travels in the API calls. Under fallback credit, a beta feature of the Messages API, a refused response carries the token at `stop_details.fallback_credit_token`. You copy it into the `fallback_credit_token` parameter of your retry, and the retry is billed as if the fallback model had been handling the conversation from the start.

The token has a second use: it can let the fallback model finish a partially written answer instead of beginning again. Send the `fallback-credit-2026-07-01` beta on both the first request and the retry, and be aware that some refusals come back without a token.